In a homework-checking tool on Claude Haiku 4.5, one slider sets the response length, and the code gives reasoning half of it. Short settings fail with a 400 error. So does a "deep" preset that uses the same number for both values.

Both failures come from the limits on `budget_tokens`, the thinking budget of extended thinking (thinking type `"enabled"`, deprecated) in the Claude API. The smallest accepted budget is 1,024 tokens. Without interleaving, which means thinking between tool calls, the budget must also stay strictly below `max_tokens`.

| `max_tokens` | `budget_tokens` | Result |
| --- | --- | --- |
| 1,500 | 750 | 400 error: under 1,024 |
| 6,000 | 6,000 | 400 error: not less than `max_tokens` |
| 6,000 | 3,000 | Within both limits |

The fix is to clamp the computed budget to at least 1,024 and keep `max_tokens` above it.